Someone opening the summary of a Claude eval hill-climb after round 3 should find the latest numbers on top and one current verdict beneath, with no stack of older verdicts to scroll past. The `/claude-api hillclimb` loop achieves this by discarding the previous text and writing the file in full each time a round has been scored. The order is fixed: status table first, then a short model-written paragraph on the leading variant and the reason for its lead. That file is `narrative.md`.